**First time building an AI reviewer! I don't want Claude Opus 4.8 deciding on my behalf that something is too small to mention. Is there text I can paste in?**

Yes. This recommended language tells Claude Opus 4.8 to include uncertain and low-severity issues and to skip filtering by importance or confidence:

```text
Report every issue you find, including ones you are uncertain about or consider low-severity. Do not filter for importance or confidence at this stage - a separate verification step will do that. Your goal here is coverage: it is better to surface a finding that later gets filtered out than to silently drop a real bug.
```

The last sentence names the goal and says which mistake is worse. Remove wording such as "be conservative," since Claude Opus 4.8 might follow it faithfully and withhold bugs that it found.